**Troubleshooting: the Claude API rejects a model ID with a date appended**

*Symptom.* A request that names `claude-opus-5-6` or `claude-sonnet-5-6` with a date added to the end returns an API error.

*Likely cause.* The developer has seen `claude-haiku-4-5-20251001` and assumed that each model has a similar form. That string is the full ID of Claude Haiku 4.5, an Active model with 200K context and 64K max output, which also answers to the alias `claude-haiku-4-5`. Among current recommended models, only Claude Haiku 4.5 lists a dated full ID. An invented date yields an incorrect ID.

*Fix.* Remove the date and send the alias, the short ID that is the preferred way to reference any current model.

| Intended model | Alias |
|---|---|
| Claude Opus 5.6 | `claude-opus-5-6` |
| Claude Opus 5.5 | `claude-opus-5-5` |
| Claude Opus 5 | `claude-opus-5` |
| Claude Sonnet 5.6 | `claude-sonnet-5-6` |
| Claude Sonnet 5.5 | `claude-sonnet-5-5` |
| Claude Sonnet 5 | `claude-sonnet-5` |
| Claude Sonnet 4.6 | `claude-sonnet-4-6` |

All seven models in the table are Active. Each provides a context window of 1M tokens and up to 128K output tokens.

*Check.* Fetch the alias from the Models API over raw HTTP. The JSON response includes `id`, `display_name`, `max_input_tokens` and `max_tokens`.

```bash
curl https://api.anthropic.com/v1/models/claude-opus-5-6 \
  -H "x-api-key: $ANTHROPIC_API_KEY" \
  -H "anthropic-version: 2026-10-21"
```